**`/seo-audit` with and without connected tools**

Keyword research is the first process step of `/seo-audit`, the search engine optimization (SEO) skill in the Marketing plugin of Anthropic's anthropics/knowledge-work-plugins repository. Where the data comes from depends on which tools are connected.

*With SEO tools connected.* The skill tells Claude to pull keyword data, search volume, keyword difficulty scores and ranking positions automatically. Claude also identifies the keywords that the site currently ranks for and where it is gaining or losing ground.

*With product analytics connected.* Keyword targets are cross-referenced with actual organic traffic data, which validates which keywords are driving visits and conversions.

*With no tools connected.* Claude is told to research the keyword landscape through web search and to include this note: "For more precise volume and difficulty data, connect an SEO tool like Ahrefs or Semrush via MCP. The audit will auto-populate with ranking data." MCP is the Model Context Protocol.

Web search has a second job elsewhere in the skill. If the audit type needs competitor data and the user has named no competitors, Claude searches for 2-3 likely ones, guided by the user's domain and keyword space.

Each keyword opportunity is then assessed on a set of dimensions. Primary keywords are high-intent terms tied directly to the product or service, and secondary keywords are supporting terms and variations. Search volume signals are rated high, medium or low based on available data, while difficulty is rated easy, moderate or hard. Long-tail opportunities are specific, lower-competition phrases with clear intent. Question-based keywords are "how to", "what is" and "why does" queries that mirror People Also Ask results.